# Which saved Claude Enterprise and Compliance API data should you fetch again?

Use these cases to decide whether a stored copy is still complete.

## You saved Claude Enterprise cost and usage reports for November or December 2026

Request both months again and replace your rows. On December 22, 2026, these reports, which come from the Usage and Cost Analytics API and the Claude Enterprise Analytics API, started to include some costs during the month and no longer only after its close. The fresh totals can be higher than your saved ones. The difference is timing, not new charges.

## You exported chats and generated files with the Compliance API

The answer depends on whether you hit a bug that lasted until December 11, 2026. The generated-file download and metadata endpoints rejected IDs beginning with `claude_file_`, responding with a 400 `Invalid claude_gen_file_id format` error, so an export could be short of files. The release notes of December 28, 2026 reported that these endpoints accept every ID in a chat message's `generated_files` array.

- If you got the error and kept the IDs, retry them.
- If you got the error and didn't keep the IDs, export the chats again and download whichever files are missing.
- If your integration sends these IDs to the file endpoints, its code can stay as it is.

## A member's instructions come back empty from the Compliance API

Treat an empty result as inconclusive. On January 5, 2027, the user preferences endpoint (beta) began to withhold saved instructions for some members, namely some of those who were part of a domain claim or had started moving their personal account's data into an organization. Such a member appears to have no instructions even after saving new ones, so waiting for the member to save again doesn't bring them into view.